Catching drug-drug interactions and prohibited medications is the aim of the investigator's review of a trial participant's medications at every visit. Each visit also documents seven details for every concomitant medication: drug name, dose, route, frequency, indication, start date and stop date. The medications go into the eCRF (electronic case report form), and changes to them are documented in real time. These requirements are part of the Section 6.6 guidance in the clinical-trial-protocol skill, which lives in Anthropic's GitHub repository anthropics/healthcare.